Nobody at Anthropic reviews the container that you build to run an agent's tools, so flaws in it go unnoticed unless you find them. Sensible defenses include removing unneeded Linux capabilities, mounting the root filesystem as read-only, and using an account other than root. In self-hosted Claude Managed Agents sandboxes (beta), this duty is called sandbox image quality and runtime hardening, and it belongs to the developer.